BindCraft (Pacesa et al., Nature 2025) has its own AlphaFold2 (AF2) acceptance marks for binder designs. As listed in the binder-gauntlet thresholds reference in anthropics/life-sciences, they are pLDDT > 0.8, i_pTM > 0.5 and normalised i_pAE < 0.35. BindCraft also filters on a bound-vs-unbound binder RMSD (root-mean-square deviation) below 3.5 Å. The reference says to verify the AF2 marks against BindCraft's `default_filters.json` before quoting them.